`thinking={"type": "enabled", "budget_tokens": 10000}` is the setting that undoes a move to adaptive thinking in the Claude API. On Claude Opus 4.6 and Claude Sonnet 4.6, putting it back returns the request to extended thinking, the deprecated mode with a fixed thinking budget. Make the change between turns. Expect the following request to miss the prompt cache. With the Python SDK, a rolled-back request looks like this:

```python
client = anthropic.Anthropic()

response = client.messages.create(
    model="claude-opus-4-6",
    max_tokens=16000,
    thinking={"type": "enabled", "budget_tokens": 10000},
    messages=[{"role": "user", "content": "Is 391 a prime number?"}],
)
```